**Q: Our team's settings file has `CLAUDE_CODE_MAX_SUBAGENTS_PER_SESSION` in it, yet sessions blow right past the number. What's broken?**

Nothing is broken. That variable was removed in Claude Code v2.1.224 and is now a no-op, so you can delete the line. It used to cap the total number of subagents Claude could spawn with the Agent tool over one session, defaulting to 200, and spawning past the cap failed with `Subagent spawn limit reached`.

Two other subagent limits remain. The concurrent limit, set with `CLAUDE_CODE_MAX_CONCURRENT_SUBAGENTS`, governs how many subagents can be running in a session before the Agent tool refuses another. The depth limit, set with `CLAUDE_CODE_MAX_SUBAGENT_SPAWN_DEPTH`, governs how many layers of subagents are allowed below the main conversation.